If the tunnel client of a Claude Enterprise MCP tunnel isn't running at all, skip the `doctor` diagnostic command and take the route for your install. A Helm pod with any status other than `Running` belongs to the steps for a rollout that doesn't finish, where each status has a fix. A stopped Docker Compose container reports its error in its log, which you match against the tunnel client errors after reading it in the deployment directory:

```bash
docker compose logs tunnel-client
```